**Q: Need numbers for a design doc: editing the system prompt mid-chat versus sending a system message on the Claude API. Same for effort.**

Anthropic tested both ways on the Messages API with Claude Fable 5.1, Claude Opus 5.5, and Claude Sonnet 5.5. The setup was a cached conversation of about 100,000 tokens holding the model's first reply with its thinking.

| Change | Cost versus the in-message form | Cost |
| --- | --- | --- |
| System prompt edit | about 25 to 50 times | up to $1.26 USD |
| Top-level effort change | 20 to 40 times | up to $1.02 USD |
| Either change in a message | baseline | up to $0.026 USD |

The in-message forms are mid-conversation system messages and per-message effort (in beta). Check that your model supports each.